A Claude API request that specifies no effort level runs at `medium` on Claude Haiku 5.5, Claude Sonnet 5.6 and Claude Opus 5.6, but at `high` on Claude Fable 5.2. Switching from Claude Opus 5.6 to Claude Fable 5.2 therefore changes the level when nothing is specified. To get a level other than the model's default, a developer explicitly sets the effort parameter.